Adding reps, adding cases, or switching to a finer-grained metric are the fixes for an eval that is too noisy to guide iterative improvement of a Claude-powered app. They belong before round 1, not after five wasted rounds. The symptom is measurement noise bigger than the gap from baseline to ceiling, or bigger than the least gain anyone would act on; exceeding just one is enough to hide a real in-scope win. In hill-climbing terms, the noise floor is larger than the headroom or the minimum actionable improvement.